**Client-side fallbacks middleware (Anthropic.Aws 0.5.0)**

Client-side fallbacks middleware is a client feature of the Anthropic C# SDK that handles fallbacks in the client instead of on the server. It is intended for API providers that do not support server-side fallbacks. The SDK's AWS package, Anthropic.Aws, added it in version 0.5.0 on 2026-06-09, the release that also added support for server-side fallbacks on refusal and for the models claude-mythos-5 and claude-fable-5.